# Anatomy of a directory plugin in Claude Desktop on 3P

The organization plugins directory, `org-plugins/`, is a folder on each device from which Claude Desktop on 3P loads plugins system-wide. It serves devices with no access to a git server or an HTTPS file host, while most deployments are better served by a plugin marketplace. Within it, every subdirectory is a single plugin, canonically named after the directory.

```text
org-plugins/
└── code-reviewer/
    ├── .claude-plugin/
    │   └── plugin.json
    ├── version.json
    ├── .mcp.json
    ├── agents/
    │   └── code-reviewer.md
    ├── commands/
    │   └── find-all-bugs.md
    └── skills/
        └── security-review/
            └── SKILL.md
```

The manifest, `.claude-plugin/plugin.json`, is what makes the folder count as a plugin. Without it Claude Desktop ignores the folder, unless a `SKILL.md` at the folder's top level declares `agents` or `mcpServers` in its frontmatter. For this reason a lone skill is distributed inside a plugin that has a `plugin.json`, at `skills/<name>/SKILL.md`, as `security-review` is above.

`version.json` holds the version that triggers updates, such as `{"version": "1.2.3"}`. The folders `agents/`, `commands/`, `skills/`, and `hooks/` contain sub-agents, slash commands, skills, and hooks respectively, all written in the Claude Code plugin format.

MCP servers are declared in `.mcp.json`, each under its own name. This example defines one remote server called `internal-search`, reached over HTTP with OAuth:

```json
{
  "mcpServers": {
    "internal-search": { "type": "http", "url": "https://mcp.example.corp", "oauth": true }
  }
}
```